# Briefing: memory on the research desk

**Subject.** The research-desk workshop, part of Anthropic's cwc-workshops GitHub repository, builds a team of SEC filing agents on Claude Managed Agents that pool what they learn in one memory store.

**Where the store comes from.** The **Staff the desk** button on the Setup tab creates a memory store named `desk-memory`, alongside a Skill and three agents (a financials extractor, a risk analyst and the filing analyst that coordinates them). The store holds the desk's long-term knowledge and is mounted into every session as a filesystem. Like the other resources it is persistent and versioned, and `desk.json` on the local machine keeps nothing but the ids.

**When a session gets it.** A session receives its resources at creation. The head of research's Act 1 conversation began before the store existed, so staffing the desk restarts that conversation and the next session mounts the store.

**How analysts mount it.** In `src/lib/analysis.ts`, TODO(workshop-5) adds a `memory_store` resource, with `read_write` access and mount instructions, to each new analyst session. The workshop stresses that the agent calls no separate memory API. The session simply starts life with the filesystem in place.

**What it does for analysts.** When a ticker is analyzed twice, the second session's first events show the analyst finding its own earlier note and revising it instead of beginning from nothing.

**What it does for the head.** Given a portfolio question, the head reads desk memory first. It then calls its custom tool and idles at `requires_action` while the server runs one analyst session per ticker, receives the validated scorecards as the tool result, and writes the ranked report in the same conversation. A memory-only follow-up involves no dispatch. The conversation also survives a closed tab, because none of it was held in the browser.